**Q: Abstract class errors building against Zoom Video SDK on Windows. Am I missing some virtual method implementations?**

Yes, that is the cause given by the `video-sdk/windows` skill in the partner-built Zoom plugin for Claude. The skill lists abstract class errors third among its most critical issues from real debugging and traces them to missing virtual method implementations. For this error it sends you to its Delegate Methods reference, `references/delegate-methods.md`. A delegate is the object you implement so the SDK can call back into your app, and the reference covers all 80+ callback methods. Compare your C++ delegate class against that list to find the methods you have not yet implemented.